**Q: My Claude Managed Agent needs an in-house binary that only exists on our build servers. My other agent just writes slide decks. Same environment type for both?**

Probably not. With a `cloud` environment, Anthropic provisions a sandboxed container per session where the tools execute. With `self_hosted`, your own worker runs the tools.

Three signals point to `self_hosted`: the tools must run on your infrastructure, secrets can't leave that infrastructure, or the job needs binaries or data that the cloud container won't have. Your build agent matches the third signal, so `self_hosted` is the one to consider there. The slide-deck agent shows none of the signals, and a simple job like that should use `cloud`. In both cases Anthropic still runs the agent loop.